A new `log_level` or an extra range in `upstream.allowed_ips` isn't in use on a running Claude Enterprise MCP tunnel stack just because the file was edited. One more step remains, called applying the change. As for which instructions to edit by, a team that deploys through Argo CD or `kubectl apply` uses the ones for Helm, unless a part or tab of the documentation names its tool.